An online course provider wants quiz questions for every lesson in its back catalog. Its script loops over the lessons, awaiting one `client.messages.create()` call after another, and the developer would prefer to hand over the whole set in a single submission.

Message Batches, the Claude API's batch processing feature, does this, and the Anthropic TypeScript SDK exposes it under `client.messages.batches`. The `create` method takes a `requests` array. Each object in it carries a `custom_id`, an identifier for that request, and `params`, which are exactly those of a standard Messages API request. The existing request bodies therefore move over unchanged.

```typescript
const batch = await client.messages.batches.create({
  requests: lessons.map((lesson) => ({
    custom_id: lesson.slug,
    params: {
      model: "claude-opus-5-6",
      max_tokens: 1024,
      messages: [{ role: "user", content: `Write quiz questions for: ${lesson.text}` }]
    }
  }))
});
```

`lessons` is the provider's own data. Results become available once the batch's `processing_status` is `'ended'`.